More than half a million AI-suggested responses, an average of 26 seconds cut from message response time, and an average of 11 hours a week saved by property managers on communications: these figures come from a single Claude deployment in property management software. A fourth figure, 3x adoption rates, was attributed to the faster response times of Claude 3 Haiku. Anthropic reported all four in its case study of AppFolio.